To save space in his code-review agent on the Claude API, Kwame wrote a script that strips out old tool exchanges completely, both the request and the response. Afterward the transcript holds no trace that a file was ever opened.

Tool-result clearing does the job more precisely. It is a sub-transcript operation: it walks the message list and replaces old `tool_result` content blocks, which hold what a tool returned, with a short placeholder. Everything else stays untouched, including user messages, assistant reasoning and the `tool_use` block that records each call. The bulky payload is gone, but the record remains, so the model still knows that it made the call. This differs from compaction, which flattens the whole transcript into a summary. Kwame can replace his script with `clear_tool_uses_20250919`, enabled with the beta header `context-management-2025-06-27`.